**One message in my chat got refused, and now every follow-up is refused too, even innocent ones. Why is it stuck?**

The declined turn is still in the conversation. On the Claude API, as long as a conversation contains the turn that was refused, the same model keeps answering later turns with refusals (`stop_reason` of `refusal`). Appending a harmless message doesn't clear that.

You have three ways out:

1. Delete the declined turn from the conversation.
2. Rewrite that turn in different words.
3. If you retried the request on another model and it answered, carry on with that model.

The advice differs when the conversation lives in a message thread. There, the fix is to start another thread.